`--aws-sigv4` is the curl option that the documented example for the beta Send Events endpoint (Claude Managed Agents on Amazon Bedrock) uses to authenticate with AWS Signature Version 4. Its value is `aws:amz:$AWS_REGION:bedrock`. Two more options accompany it: `--user` holds the access key ID and secret access key joined by a colon, and the `x-amz-security-token` header holds the session token.

```bash
--aws-sigv4 "aws:amz:$AWS_REGION:bedrock" \
--user "$AWS_ACCESS_KEY_ID:$AWS_SECRET_ACCESS_KEY" \
-H "x-amz-security-token: $AWS_SESSION_TOKEN" \
```